Code that reads Claude Platform usage or cost rows needs a project tag key's stored spelling, which isn't always the spelling sent. Requests to the Usage and Cost Analytics API ignore case in tag keys and respect it in tag values, but rows always show the key in its stored form. To learn the stored spellings, list the tag keys, which takes an Enterprise Admin API key holding the `read:project_tags` scope. Reporting by project tag is a beta feature (header `analytics-usage-cost-2026-08-24`).